An administrator who wants to bring a new person into an organization programmatically needs that person's email address and a role to give them. The Claude API handles this by sending an invitation by email address, and the operation that does it is named Create Invite. It uses the HTTP method POST on the path `/v1/organizations/invites`, and it is one of the beta organization endpoints.